Humans set the strategy and Claude carries out the work: this is how Anthropic's June 24, 2026 article "Building effective human-agent teams" divides labor when it likens work with AI to a multiplayer game. The arrangement has people and agents sharing one workspace and serving the goals of the whole team. Anthropic attributes the change to the release of tools like Claude Tag.